**Free, repeatable grading and where it breaks**

A Claude app that extracts an invoice total returns a number, so code can decide whether it is right, at no cost and deterministically. The same holds for labels from a fixed set, JSON tested against a schema, substring matches, compiling code and passing tests. A paragraph of explanation is different: many phrasings are valid, so matching on text is brittle and a model judge is the better grader. The code-based approach for constrained outputs is called a programmatic check.